**Q: Before I connect this: if I ask Claude to buy a label through the EasyPost plugin, it checks with me before any money moves, correct?**

Correct, according to the EasyPost plugin's listing in the Claude marketplace. The listing says that Claude shows the carrier, the service and the price, and asks you to confirm first. This applies to the two actions that the listing names as chargeable: buying a shipping label and adding insurance. Either one charges the payment method on your EasyPost account, so that is where the cost lands once you have confirmed. Read the carrier, service and price that Claude displays before you agree, because the charge is a real one.